**My first few decks from Claude Slides came out kind of generic. What should I be telling it up front?**

Generic results usually mean Claude had too little context, and Claude Slides decks improve as you give it more. Start by stating the purpose of the deck and who is going to read it. Then supply two kinds of material. The first is information: attach files like a memo or your meeting notes, or tell Claude which project or connected tool holds them. The second is design: attach an earlier deck whose look you like, or name your design system. A request that covers purpose, audience, content and look gives Claude something concrete to build from.